The QuickDesign skill's first-frame reference, `first-frame-not-camera-motion.md` in anthropics/claude-plugins-community, explains what defines a cut when consecutive Seedance 2.0 reference-to-video (R2V) segments are concatenated. If a segment's frame 1 has meaningfully different framing from the previous one, for example medium to close-up, the cut reads as cinematography. The 4-15 seconds of micro-movement inside a segment is, in the file's word, decoration, and it does not define the cut.